**Q: I work on build infrastructure, and someone mentioned that Netflix uses multiple Claude agents on logs. What did they build, and why would it need more than one agent?**

A: Netflix's platform team built an analysis agent that processes logs from hundreds of builds across different sources. Its changes affect thousands of applications, so what matters is finding the issues that recur across many of them. The team uses multiagent orchestration in Claude Managed Agents, a feature in which a lead agent delegates pieces of a job to specialist agents. Orchestration lets the agent analyze batches in parallel and surface only the patterns worth acting on. Anthropic described this use in its May 19, 2026 announcement.